Giving a Claude Managed Agents session a tunneled MCP server through the Claude Console starts with being in the right workspace, namely the one that holds the MCP tunnel. From `platform.claude.com/sessions`, select that workspace and click **Create session**. Picking one of your existing agents won't work here, since this dialog box adds MCP servers to new agents only. The entry you need in the **Agent** dropdown is **Create new agent**. MCP tunnels on Claude Platform are in research preview.